**`iss` mismatch on the AWS STS federation path**

An `iss` mismatch is the most common AWS-side cause of a failed Workload Identity Federation exchange between an AWS STS token and the Claude API. It occurs when the token's issuer differs from the `issuer_url` of the federation issuer registered with Anthropic. The AWS account's STS issuer URL, which has the form `https://<uuid>.tokens.sts.global.api.aws` and is unique to the account, must match that registered value exactly.